**Tool calls denied during a plugin eval**

If an eval case for a Claude Code plugin needs Claude to run shell commands or write files, and those calls are being denied, a missing grant is the first thing to check. `claude plugin eval` lets runs use only the read-only built-in tools until the person running the suite permits more. `Bash` and `Write` both fall outside that set. Permission is given on the command line by listing tool names after the `--allow-tools` option, as in `--allow-tools Bash Write`.